Take a Claude Haiku 4.5 call that reserved 8,000 tokens for thinking out of a 16,000 token limit:

```json
{
  "model": "claude-haiku-4-5",
  "max_tokens": 16000,
  "thinking": { "type": "enabled", "budget_tokens": 8000 },
  "messages": [{ "role": "user", "content": "..." }]
}
```

Its Claude Haiku 5.5 counterpart in the Messages API has no thinking budget, because the budget form gets a 400 error there. The model ID changes, an effort level is added, and the thinking type is swapped:

```json
{
  "model": "claude-haiku-5-5",
  "max_tokens": 16000,
  "thinking": { "type": "adaptive" },
  "output_config": { "effort": "medium" },
  "messages": [{ "role": "user", "content": "..." }]
}
```

The result is called adaptive thinking.